A developer who wants to learn Anthropic's coding agent through a course, without paying for it, can go to anthropic.skilljar.com/claude-code-in-action. The course found at that address costs nothing and covers Claude Code. Its title is "Claude Code in Action," and it is one of the resources an organization can share with engineers when it launches Claude Code.